**I'm documenting what Claude Desktop writes to our laptops. When Claude makes a file in Chat or Cowork, where can it end up?**

On Claude for Government, Claude creates files on the user's device in places such as these three:

- A folder that the user attached to a Cowork task.
- The working folder that each task or conversation gets inside the application data directory, which is `%LOCALAPPDATA%\Claude-3p` on Windows, `~/Library/Application Support/Claude-3p` on macOS, and `~/.config/Claude-3p` on Linux.
- The user files directory, `~/Claude` by default, for artifacts (interactive pages that Claude writes and the application displays).

Treat these as examples of where files land, since the list isn't presented as exhaustive. Shell commands have a firm limit: on the device they can write only to attached folders and the task's working folder.